Which ID follows `ctx` when a Go program rotates an MCP OAuth credential stored in a Claude Managed Agents vault, say after refreshing its tokens? It is the credential's ID. The ID of the vault, the container of MCP server credentials, moves into the params as `VaultID`. Adding a credential with `Credentials.New` takes `vault.ID` in that position instead, so the two calls are easy to mix up. Here `oauthUpdate` is an `anthropic.BetaManagedAgentsMCPOAuthUpdateParams` value with the new tokens:

```go
_, err = client.Beta.Vaults.Credentials.Update(ctx, credential.ID, anthropic.BetaVaultCredentialUpdateParams{
    VaultID: vault.ID,
    Auth: anthropic.BetaVaultCredentialUpdateParamsAuthUnion{
        OfMCPOAuth: &oauthUpdate,
    },
})
```

The rotation method is `client.Beta.Vaults.Credentials.Update`.